An in-house lawyer at a parts distributor has three letters on her desk this week: one chasing an unpaid invoice, one telling a former reseller to stop using the company's logo, and one asking a vendor to keep its records ahead of a possible dispute. She wants one place for all of them. In the Litigation Counsel plugin (`litigation-legal`) of Anthropic's claude-for-legal GitHub repository, that place is the `demand-letters/` folder. It holds the pre-litigation work product for every demand letter the counsel sends. Five kinds are covered: payment demands, breach/cure notices, cease-and-desist letters, employment separation demands and preservation demands. Her invoice letter is a payment demand, the logo letter a cease-and-desist and the records letter a preservation demand, so all three belong in `demand-letters/`.